**Q: I'm new to accounting. When Anthropic's finance plugin talks about a "GL to subledger" reconciliation, what is actually being compared with what?**

The reconciliation skill in Anthropic's finance plugin describes it as comparing the balance of a general ledger (GL) control account with the balance of the detailed subledger. The skill names six common accounts, each with the record to check it against:

- Accounts receivable: the AR subledger aging
- Accounts payable: the AP subledger aging
- Fixed assets: the fixed asset register
- Inventory: the inventory valuation report
- Prepaid expenses: the prepaid amortization schedule
- Accrued liabilities: accrual detail schedules

In every pairing, the GL control balance sits on one side and the detailed record sits on the other.